To find out which apps exist in a Modal workspace, or to check on running function calls and Sandboxes, a user can ask Claude, provided Claude has been connected to Modal. The same connection lets Claude search Modal's docs during a task. These listing, checking and documentation-search abilities come from the Modal connector in the Claude marketplace on claude.com.